Opening a new line of business, a coffee roaster asks its developer to automate everything: create a "wholesale account" label, make it mandatory, and spin up a Claude project per account. The developer searches for the calls and finds none.

The Claude Admin API's project tag endpoints (beta, header `ce-project-tags-2026-10-09`) create neither projects nor tag keys, which are the label names. Several settings are also handled by an organization owner on the claude.ai tags page, https://claude.ai/admin-settings/tags:

- archiving or restoring a tag key, or a value on its list
- switching a tag key between **Predefined values only** and **Any value**
- requiring a tag key on newly created projects
- allowing a tag key on chats and sessions, or requiring it on new ones

Once the tag key and projects exist, the script can add account names to the key's list and set them on projects.